**Q: As far as I know, organization plugins in Claude Desktop don't work on Linux, so our Linux users just go without. Still true?**

No. For third-party deployments, where Claude Desktop is deployed with a third-party provider, v18.35363.2 (2026-12-04) added organization plugins on Linux. Administrators place the plugins in this folder, and Claude Desktop installs them:

```
/etc/claude-desktop/org-plugins
```

The same release made a second change that matters if you lock down plugin directories: organization plugins with read-only folders began to install on macOS and Linux too. Both changes were listed for third-party deployments, so confirm that your Linux computers are deployed that way and have updated to the release before you rely on the folder.